**A conversation about encryption keys and a Claude Enterprise MCP tunnel**

Two engineers were documenting their MCP tunnel, the connection that lets Claude call MCP servers inside their network. Their organization used customer-managed encryption keys.

"I wrote that our key encrypts the tunnel's data," the first said. "Is that accurate?"

"Only in part," the second replied. "Our key encrypts the tunnel names and the certificate authority certificates that we add while the key is active. Keep that condition in the sentence."

"What's left over?"

"Three things are under Anthropic's key: the names of our tokens, the certificate fingerprints, and the connector URLs."

The first engineer made the correction and asked about the tool calls. "Which key applies to the MCP requests and responses?"

"That depends on which Claude product sends them. They follow that product's key coverage, so that's the coverage to look up."

"I also need a line on what the tunnel client sends when it connects."

The second engineer listed the items. "It sends Anthropic the tunnel ID and the names that we gave our routes, so a route called `docs` is reported under that name. It sends the version of the tunnel client and the version of the proxy. We deploy with Helm, so the chart version goes along as well."

"And if we weren't on Helm?"

"Then you'd drop the chart version from the list and keep the rest."